Anthropic's customer Q&A on Zapier, titled "How Zapier's marketing and engineering teams use Claude Cowork to delegate real work," is an interview with three Zapier employees. They are Head of Product Marketing Joe Stych, AI Automation Engineer Larisa Cavallaro, and Senior Manager of Influencer Marketing Matt Brown. According to the Q&A, their three teams adopted Cowork quickly when it launched and pushed it in very different directions. The conversation, which was edited for length and clarity, describes what those workflows look like in practice.